A user of Litigation Legal, the Claude marketplace plugin, may need to alter a single setting in their litigation practice profile, for example the practice role or the side, which can be plaintiff, defense or mixed. Repeating the plugin's entire cold-start interview is not required for that. The guided tool named customize handles the single change.